**Finding out whether Claude Code is using an API key or an Anthropic profile**

Someone who has configured an API key alongside an Anthropic profile may be unsure which one Claude Code has picked. The warning that appears in this situation answers the question by naming the one in use, and it also gives the way to change over to the profile. Both details were added to the warning in Claude Code 2.1.327 (November 17, 2026).